A before hook is the code in an overridden `execute` that precedes the call to the parent's `execute`. On a beta browser toolset driver in Anthropic's Python and TypeScript SDKs, it runs after three checks: the URL policy, the file policy, and `confirm`. The hook is allowed to modify the member's input. Whatever it changes goes forward without the SDK checking it again.